A backend engineer launches his agent script and it sits on one line forever. On an earlier try it had complained that it had no tools.

Both symptoms have one cause in Agent Battle, the workshop in anthropics/cwc-workshops where a Claude Managed Agent drives a Minecraft bot over MCP. The `/cwc-fix` command says that when `my_agent.py` reports "no tools" or hangs forever at "looking for existing agent", the file `.agent_cache.json` is stale and points at a dead agent.

Deleting the cache file clears the bad reference, and then he runs the script again:

```bash
rm -f .agent_cache.json
python3 my_agent.py
```

The cache file is the only thing this branch removes, so his prompt and other `AGENT` settings remain as he wrote them.